**Logbook of a long refactoring session using compaction on the Claude API**

The agent here runs on a Claude model with the preserved-thinking check, which compares the conversation as sent and makes client-side rewrites of earlier turns invalidate later thinking blocks.

**Before the first request.** Test output and file listings are cut down inside the tools. On these models, results and images need sizing before the first request that carries them, and later clearing goes through server-side edits.

**Choosing the edit.** The session will be long, so the team picks compaction, which summarizes the conversation server-side and continues from the summary. Length matters: Anthropic's measured long run dropped by roughly a third, while its short run saved nothing. Their platform offers on-demand compaction, which the docs prefer to the token-threshold form; availability was confirmed in the Compaction documentation.

**Writing the summary prompt.** A custom `instructions` string replaces the default summarization prompt outright, so it has to carry the task-critical state by itself:

```text
Summarize the session. Keep the original goal, files already changed,
tests still failing, decisions made, and the remaining steps.
```

**After compaction.** The summarization call is billed like any other request. The team finds it under `usage.iterations` and includes it when computing cost per completed task.

**An option not taken.** One engineer suggested shortening history in the client. Two forms would have stayed valid: a single summary message replaying nothing earlier, or a prune followed by dropping every later thinking block. The second discards that reasoning, and the team stayed with the server-side edit.